Behind a TLS-inspecting proxy, Claude Code has an automatic certificate repair, and from version 2.1.319 it does not run if `ALL_PROXY` is the sole proxy variable defined. Users should point `HTTPS_PROXY` at the proxy's http:// URL instead. A second proxy change in 2.1.319 applies where the host manages the network: only the process environment, not a settings file, can supply `CLAUDE_CODE_PROXY_RESOLVES_HOSTS`.